**Q: We're a small shop. No contract system, no DocuSign, and half of us don't use Slack. What does the commercial-legal plugin do when those tools aren't there?**

It falls back to a manual route for each one. The practice profile of the commercial-legal plugin (Anthropic's claude-for-legal GitHub repository), which is the team document written by the cold-start interview, lists four integrations with a status and a fallback:

- Without a contract lifecycle management (CLM) system such as Ironclad or Agiloft, record-keeping is manual and the renewal-tracker skill runs against a local register.
- Without e-signature such as DocuSign, you route for signature outside the plugin.
- Without document storage (Drive, SharePoint or Box), you upload agreements directly for each review.
- Without Slack, alerts and stakeholder summaries are delivered inline instead of posted.